**Which modules does a new idea go through in scientific-problem-selection?**

Four of them. The scientific-problem-selection skill, in the bio-research plugin of Anthropic's anthropics/knowledge-work-plugins repository, divides its framework into numbered modules that it also calls skills. The "Pitch an Idea" workflow covers the early stages of problem selection and evaluation with Skills 1 through 4. Skill 1, Intuition Pumps, refines and strengthens the idea. Skill 2, Risk Assessment, identifies and manages project risks. Skill 3, Optimization Function, defines success metrics. Skill 4, Parameter Strategy, determines which aspects of the project to fix and which to keep flexible.